`AnthropicBackend`, a class in the Claude API Java SDK, exposes its base URL through `baseUrl()` in the release for API version `2026-10-21`. The v2 getter `getBaseUrl()` has been removed, so each call to it has to be renamed. Only the name differs: `baseUrl()` returns the same value that the old getter did.

```java
// backend is an AnthropicBackend

// v2
backend.getBaseUrl();

// Release for 2026-10-21
backend.baseUrl();
```